Designing a schema, writing server functions, setting up auth, handling file storage, planning scheduled jobs or adding real-time multiplayer features on Convex are all tasks where one Claude marketplace plugin says it can help Claude. According to its marketplace listing, that plugin is Convex Backend, made by Convex.